**Q: My plan for stubborn sessions after a self-hosted Claude Managed Agents database restore is to interrupt them and then archive. Good idea?**

No, pause the session's agent instead. An interrupt can let the agent answer a queued message again.

After a restore you repeat each forced stop, archive sessions that ended after the backup, and delete again the ones you deleted. A `running` session refuses both archive and delete, and an `idle` session with a queued message can refuse the archive. Pause its agent, wait until the agent is `paused`, and retry.

Unpause that agent after the last archive and delete if you read the agent list before the restore, it wasn't among the `pausing` or `paused` agents you noted, and you didn't archive it.